Three of a game-localization vendor's twenty studio clients have been accepted by Anthropic; the other seventeen are waiting or never applied. All twenty are served from a single Google Cloud project, and an engineer proposes changing the retention arrangement on that project to serve the three. The studios are end customers who apply directly to Anthropic for zero data retention (ZDR) on Covered Models, and the vendor uses Claude Models on Google Cloud (Google managed).

ZDR has to stay off any project that serves unapproved end customers, and this project serves seventeen of them. On this platform ZDR can cover the whole project, so it could reach studios Anthropic hasn't approved. The vendor should ask its Anthropic account team how to send the three approved studios' traffic, and should contact that team before accepting the Platform Zero Data Retention terms.